Windsor.ai for Social Media is a Claude marketplace connector whose reports vary by platform. For TikTok it can report views, likes, comments, shares and follower changes. For Facebook Pages and LinkedIn Pages, which share one list of metrics, it can report impressions, reactions or likes, comments, shares and follower growth. For Threads it can report post views, likes, replies, reposts and quotes.